A skill in Claude Code is a folder of instructions and resources that Claude Code can discover on its own and draw on to handle a task more accurately. The heart of each skill is a markdown file called `SKILL.md`. At the top of that file sits frontmatter, a short metadata block, which gives the skill a name and a description.